Bookmarking the address seemed sensible to a developer of a laundromat machine-status app, who wanted quick access to the browser view of her agent each morning. A bookmark is the wrong tool for this URL.

The address printed by `ant beta:sessions connect --web` (`ant` CLI 1.32.0 or later) can be opened once, within 2 minutes of being printed. The tab that opened it can be reloaded. Viewing the Claude Managed Agents session anywhere else means running the command again.

One failure doesn't use up that single opening. The latest `ant` version launches the viewer through a redirect file in the system's temporary directory. A browser that can't access that directory shows an error such as "File not found" or `ERR_FILE_NOT_FOUND`. In that case she can still paste the printed URL into the address bar within the 2 minutes.